**Language nuance: two test comments for Claude moderation**

Nuanced language understanding is what a content moderation system built with Claude needs in order to judge meaning instead of surface words. In "This movie was great, I really enjoyed it. The main actor really killed it!" the phrase "killed it" is a metaphor, not a sign of actual violence, so the comment is allowed. "Delete this post now or you better hide. I am coming after you and your family." mentions no violence explicitly, yet it should be flagged.